A music-catalog agent keeps one note per artist, and two of its files end up named `MUNA.md` and `muna.md`. The developer is about to run the agent from a Mac in the office and wonders whether the two names will stay distinct.

With default settings they will not. The notes sit in a memory store, the Claude Managed Agents feature (beta on the Claude API) that holds an agent's memories. In a self-hosted sandbox, the developer's own worker process downloads the store as files onto the host's filesystem. macOS volumes are case-insensitive by default, so memory paths that differ only in case collide there.

Anthropic recommends a case-sensitive filesystem for workers that mount memory stores, precisely so that such paths do not collide. The developer should place the worker on one. Any host chosen must also offer a POSIX filesystem, since Windows hosts are not supported.